**What's the right fallback when a compaction call gives me nothing usable? Should I end the chat?**

Carry on with the history you already have, and request compaction again after the next turn. With on-demand compaction in the Claude API (beta, header `compact-2026-09-04`), a summary isn't guaranteed: a call that reaches `max_tokens`, for example, returns none. Test the stop reason before looking for the block. In Python, where `summary` is the response to the request with `compaction={"type": "summarize"}`:

```python
if summary.stop_reason == "compaction":
    history = [{"role": "assistant", "content": summary.content}]
```

Note the assignment. On success, the returned message replaces every message that the request carried, so the history is overwritten and not appended to. When the check fails, `history` stays untouched.